Fifty-six percent of surveyed organizations said they intended to build research and reporting agents within the following 12 months, more than named any other agent type. Broken down by size, the share was 44% for startups and SMBs (small and medium-sized businesses), 57% for mid-market companies and 58% for enterprises. These figures come from the survey behind the 2026 State of AI Agents Report on claude.com.